**Issue type and priority colors in the Canopy build plan**

Canopy's build plan, in Anthropic's archived riv2025-long-horizon-coding-agent-demo repository, color-codes the issue types of the JIRA-like app: Epic is purple #9B59B6, Story is green #40916C, Bug is terracotta #BC6C25, Task is blue #2196F3 and Sub-task is gray #8896A6. Priorities reuse much of the same palette. Highest is terracotta, High is amber #E9C46A, Medium is green, Low is blue and Lowest is gray.